Public sharing of a Claude Code artifact gives anyone on the internet a link to the page, with no claude.ai sign-in required, but it doesn't extend to comments. People whose only access is the public link don't see the comments and can't add any. The threads that already exist aren't removed: they stay on the artifact, a live page published from a Claude Code session, and both you and its editors can go on reading them and replying.